**`effort`, `speed` and `inference_geo` inside `model`**

`effort`, `speed` and `inference_geo` are settings that a Claude Managed Agents (beta) agent's `model` field can hold besides the model ID. An update to a new model replaces the whole `model` value, so each omitted setting is reset. Retrieve the agent first, look at its current settings, and send the ones you want to keep. This Python update to Claude Opus 5.6 sends an effort level and a geo pin for the retrieved `agent`:

```python
updated_agent = client.beta.agents.update(
    agent.id,
    version=agent.version,
    model={
        "id": "claude-opus-5-6",
        "effort": "medium",
        "inference_geo": "us",
    },
)

print(updated_agent.model)
```